**Is there any way to see when a person at Anthropic has looked at our organization's data?**

Yes. On Claude Platform, the feature is called Access Transparency, and it gives your organization a record whenever someone at Anthropic views your data. You don't get these records through a separate feed. Each one arrives as an `anthropic_access` event in your Compliance API Activity Feed, so that event type is the thing to look for. Two limits apply. Access Transparency has to be on, either for the workspace in question or for your whole organization, and it doesn't cover every piece of data your organization has.